A university's research computing admin is linking GitHub for Claude Tag. His personal account shows up in the list, but the lab's organization, which uses single sign-on on GitHub, is nowhere to be seen. He is tempted to redo the whole connection from scratch.

Before that, he should look under the **GitHub** table on **Organization settings > Git providers**. Single sign-on (SSO) on GitHub can hide an organization from this table, and a note beneath it counts the organizations hidden that way. If the note counts one, the fix is on GitHub's side: he authorizes the Claude app for the lab's organization on GitHub, and the organization appears in the table. If its row then reads **Not linked**, the **Link** button connects it to the Claude organization.